During an Agent tool call, a host using the Claude Agent SDK for TypeScript receives a periodic signal, the same kind that other long tools send. Release 0.3.257 introduced this for the Agent tool. These frames leave a `subagent_retry` indicator untouched and never clear it. The signal is a `tool_progress` message, recognizable as a heartbeat by this property:

```ts
heartbeat: true
```